**Match the destination to the mechanism**

Ask where a request from your Linked billing back end (beta, Claude Platform) is headed, and what it must show. When it goes to `auth.claude.com`, Anthropic's authorization server, and must show that your app sent it, the mechanism is client authentication. When it goes to the Claude API under the identity of your app's operator service account, the mechanism is that account's federation rule. Setting up the first does not set up the second, since the federation rule is kept apart from client authentication.